When a job stays inside one package or subsystem, Claude needs the local conventions and the repository-wide rules, but not a sibling package's instructions. For API work in a monorepo, that means the root `CLAUDE.md` plus `packages/api/CLAUDE.md`, and nothing from `packages/web/`. Claude Code loads that combination if you launch `claude` from the subdirectory, here `packages/api/`. The trade-off is file access: Claude reaches only that subtree unless more is granted.